**Q: We ship a React Native app for iOS and Android and an Electron app for desktop. What does the Zoom plugin recommend for embedding Zoom meetings in each?**

Each app gets its own Meeting SDK skill, and both are paired with `zoom-oauth`. According to the `zoom-general` skill in the partner-built Zoom plugin (Anthropic's knowledge-work-plugins repository), the React Native Meeting Embed use case for iOS/Android apps needs `zoom-meeting-sdk-react-native` plus `zoom-oauth`. The Electron Meeting Embed use case for desktop Electron apps needs `zoom-meeting-sdk-electron` plus `zoom-oauth`. The linked files are `use-cases/react-native-meeting-embed.md` and `use-cases/electron-meeting-embed.md`.